**Q: For Zoho Books in the Small Business plugin, I assumed a `fiscal_year_start_month` of 3 means the year starts in March. Is that how it's read?**

That reading is off by one month. According to the smb-onboard skill in Anthropic's Small Business plugin, Zoho Books `get_organization` returns `country_code`, `currency_code` and `fiscal_year_start_month`, and the last of these is a zero-based month index. January is therefore 0, and 3 points to April. The owner profile stores the financial year end, which is the last day of the month before the start month. A value of 3 gives a year end of 31 March, and a value of 0 gives 31 December.